An engineer is writing the prompt that asks an agent to review test runs of his changelog skill. He needs to know what information to pass in and what kind of file will come back.

For benchmark analysis, the analyzer agent in the skill-creator plugin receives three parameters in its prompt. `benchmark_data_path` points to the in-progress benchmark.json holding all run results. `skill_path` points to the skill being benchmarked. `output_path` says where to save the notes, which are written as a JSON array of strings:

```json
[
  "Without-skill runs consistently fail on table extraction expectations",
  "Skill adds 13s average execution time but improves pass rate by 50%"
]
```

These inputs differ from the analyzer's other mode, the review of a blind comparison, which takes paths such as `winner_skill_path`, `loser_skill_path` and `comparison_result_path`.